**Q: I'm debugging a GitHub Actions run in claude-agent-sdk-typescript. I figure dumping the environment variables to the log is off limits there. Correct?**

Correct. The CLAUDE.md of anthropics/claude-agent-sdk-typescript, which guides Claude Code and other coding agents working in that repository, says never to print tokens or environment variables in workflow logs. The same sentence gives a second rule: keep each workflow's `permissions:` block minimal. Its exact wording is "Keep each workflow's `permissions:` block minimal, and never print tokens or environment variables in workflow logs." Both rules come in addition to the three protections for jobs that call Claude, which are the egress-firewall runner, the network allow list and auto permission mode.